On a wildfire-tracking dashboard, a coordinating agent hands a satellite-feed sweep to a helper. The helper spots a hotspot early, but the coordinator hears nothing until the whole sweep wraps up.

In a Claude Managed Agents session with async tools (beta, header `managed-agents-2026-04-01`), the helper is a subagent with its own thread. Its final reply to the primary thread waits until the subagent's turn ends. The subagent can send a message sooner, though, so the developer can instruct it to report urgent findings in a message instead of saving them for the final reply.

A related behavior affects cost. A subagent can read a script's output and then wait without replying to the primary thread. The server can remind it once to reply, and that reminder adds a model request.